Ibrahim, who operates a telescope-booking service for amateur astronomers, was about to generate a certificate for his agents' outbound proxy from a half-remembered command.

The egress gateway (`cma-egress`) of self-hosted Claude Managed Agents on Kubernetes has its own recipe for a certificate authority. It needs OpenSSL 3.0 or later and runs under `umask 077`:

```bash
(umask 077 && openssl req -x509 -newkey ec -pkeyopt ec_paramgen_curve:P-384 -pkeyopt ec_param_enc:named_curve -nodes -days 825 \
  -subj "/CN=cma-server egress gateway" \
  -addext "basicConstraints=critical,CA:TRUE,pathlen:0" \
  -addext "keyUsage=critical,keyCertSign,cRLSign" \
  -addext "subjectKeyIdentifier=hash" \
  -keyout egress-ca.key -out egress-ca.crt)
```

The result is a P-384 key in `egress-ca.key` and a certificate in `egress-ca.crt` that is valid for 825 days. Ibrahim loads them into the cluster and then deletes `egress-ca.key`. That file is the authority's private key, and whoever holds it can pose as any website to his sandboxes.